Claude Design, the feature for making designs and prototypes by chatting with Claude, is available on six plans: Free, Pro, Max, Ultra, Team and Enterprise. It is on by default. A standalone version of Claude Design also existed, but it closed on December 14, 2026. The feature is used through Claude itself, in conversations, in the Artifacts tab and in Claude Code.